**Q: I've got two Zoom projects coming up. One is a Contact Center app that has to track several engagements, and the other is a Virtual Agent bot we want on both the web and mobile. Where does the Zoom plugin send me?**

Both projects use the `contact-center` skill, each with a different partner. The `zoom-general` skill in the partner-built Zoom plugin (Anthropic's knowledge-work-plugins repository) maps Contact Center App Lifecycle and Context Switching, for apps that handle engagement events and multi-engagement state, to `contact-center` plus `zoom-apps-sdk`. It maps Virtual Agent Campaign Web and Mobile Wrapper, which delivers one campaign-driven bot flow across web and native mobile wrappers, to `virtual-agent` plus `contact-center`.